Nine artifact types exist for a hillclimb eval report (claude-api skill, state schema v2): `image`, `svg`, `html`, `pdf`, `json`, `text`, `code`, `file` and `url`. An adapter can state the type or skip it, because an omitted type is inferred from the artifact's `ref` location string. The field that holds it is `kind` on the `Attachment` object. Both entries below are valid:

```json
[
  { "kind": "svg", "ref": "inputs/logo.svg" },
  { "ref": "inputs/logo.svg" }
]
```